A presentation specialist checking a one-page deal briefing thinks the large numbers look oversized next to the tiny table text. He wants to know which sizes are intended.

The funding-digest skill in the S&P Global plugin sets a range for each kind of text:

- Title: 28–32pt, bold, white on the near-black header bar.
- Stat numbers: 36–44pt, bold, near-black.
- Stat labels: 10–12pt, medium gray (`6B6B6B`).
- Takeaway text: 12–14pt, near-black, left-aligned.
- Table text: 9–11pt, near-black, with gray for secondary columns.
- Link text: 9–10pt, muted blue (`2B5797`).
- Footer: 8pt, medium gray.

The stat numbers are therefore specified larger than the title, and the footer is the smallest text listed. If the specialist measures a 40pt stat number and 10pt table text, both fall within the skill's ranges.